An engineering lead at a meal delivery startup is turning a chat bot project into tickets and needs the whole sequence from setup to shutdown. The virtual-agent skill of the Zoom plugin, a partner-built Claude plugin in anthropics/knowledge-work-plugins, describes the Zoom Virtual Agent lifecycle in seven steps:

1. Provision the bot flow and the campaign/entry configuration.
2. Embed the SDK snippet and provide runtime config (`apikey`, `env`, user context).
3. Wait for readiness, then register event callbacks.
4. Start or show the engagement (`open`, `show`).
5. React to events (`open`, `close`, `engagement_started`, `engagement_ended`).
6. For mobile wrappers, forward bridge events (`support_handoff`, exit, URL commands).
7. End the session (`endChat`) and detach handlers.

The SDK here is the Zoom Campaign SDK, `zcc-sdk.js`. Step 6 applies only to mobile wrappers, so the lead can leave that ticket out of a plain web build.